An auction-house tool removes its agent's note about a lot once the lot has sold. A cataloguer occasionally adds shipping details just before that removal, so the developer wants the delete tied to the version of the text that was last read. She copies over the `precondition` object from her update code.

That object belongs to a different operation. In Claude Managed Agents memory stores (beta), where each note is a text document called a memory, only UpdateMemory accepts `precondition: {"type": "content_sha256", "content_sha256": ...}`. DeleteMemory takes its content hash under another name, `expected_content_sha256`:

```
DELETE /v1/memory_stores/{memory_store_id}/memories/{memory_id}
```

The fix is to drop the `precondition` object and supply the hash as `expected_content_sha256`. That parameter is optional, so a delete can also go out with no hash at all. The request uses the `agent-memory-2026-07-22` beta header.